Tomasz installs home heat pumps and wants to know if his social ads pay off. His customer database records closed sales but not where each buyer came from, so no sale can be linked to an ad. He still needs something useful to go on.

For cases where revenue attribution (tracing sales to a campaign) is unavailable, the growth-pulse skill in Anthropic's small-business plugin (anthropics/knowledge-work-plugins) models a good answer in three parts. It reports what is known: spend, leads and cost per lead. It explains why attribution is missing: "the CRM isn't capturing source on closed deals." It proposes a fix: whether the leads convert is the open question, and turning on source tracking would answer it next month.

The skill's gotchas file states the principle directly: "An honest gap with a fix is more useful than a confident fake number."